**I customized `oidc.scopes` on our Claude apps gateway last week, and since then developers' sessions no longer renew in the background. I assumed my list was added on top of the defaults. What broke?**

Setting `oidc.scopes` in `gateway.yaml` overrides the default OpenID Connect scope list (`openid profile email offline_access`). If your version leaves out `offline_access`, the gateway's sessions don't renew silently.

Put `offline_access` back, provided your identity provider supports that scope. An override for an Okta org authorization server that also requests groups, for example, keeps it like this:

```yaml
oidc:
  scopes: [openid, profile, email, offline_access, groups]
```

The list also has to contain `openid` in every case.